Nkechi runs a small agency whose contractors install their own tools, so some of them use Claude Code builds that are months old. She wants the shared project settings to stop Claude Code from adding any credit text or links to commits and pull requests, on every one of those machines.

The short form, `"attribution": false`, is unsafe here. It needs Claude Code v2.1.281 or later, and earlier versions reject it and skip the entire user, project or local settings file containing it. For a file that earlier versions also read, she turns off each part of `attribution` individually in `.claude/settings.json`:

```json
{
  "attribution": {
    "commit": "",
    "pr": "",
    "sessionUrl": false
  }
}
```

Empty strings remove the commit trailer and the pull request text, and `sessionUrl` set to `false` drops the session link.